Beyond the plugin that Anthropic itself provides for advisors, some partners offer plugins of their own. Two were already in place at the announcement of Claude for Financial Advisors, one from S&P Global and one from LSEG. Another was being launched at that time for Advisor Center, and it came from BlackRock.